**I picked the best model, prompt and effort for our Claude app in separate rounds. Can I report those round scores as the overall win?**

Report the final joint confirm instead. That is a pre-registered run of the full (model, prompt, effort) configuration, with effort re-sampled around the chosen point at n>=3, on held-out cases if any exist. It is judged against the same three adoption gates used during the search: quality band, cost margin and mechanism. Your per-round scores are too optimistic, because three sequential selections, each made on the data that chose it, overstate the combined win. The confirm's number is the headline for a Claude cost-reduction search.